# Questions and Answers: Building a Meeting Assistant with the Zoom Plugin

These answers concern the Zoom plugin for Claude in the anthropics/knowledge-work-plugins repository (`partner-built/zoom-plugin`).

**Where does someone with only an idea begin?**
With `/start`, one of the plugin's 15 explicit slash workflows, all of which are skills under `skills/`. It routes an app idea to the right Zoom product and build path. The README gives this example:

```text
/start Build an internal meeting assistant that joins calls, extracts action items, and stores summaries
```

**Which workflow builds a bot, and which builds a meeting flow?**
Bots, recorders and real-time meeting processors fall to `/build-zoom-bot`. A Zoom meeting flow, whether embedded or managed, falls to `/build-zoom-meeting-app`.

**How are authorization choices made?**
The `/setup-zoom-oauth` workflow picks the app's auth model, its scopes and its redirect flow.

**What if Claude itself should work with Zoom meetings and recordings?**
That is a question for `/setup-zoom-mcp`, which judges when Zoom MCP is a fit and then sets up a safe Claude workflow. In the README's sample request, the user wants Claude to search meetings, pull recording resources and create follow-up docs.

**What has to be in place before the bundled MCP servers are used?**
Bearer tokens must be exported for whichever Zoom surfaces Claude should use. A Zoom user OAuth access token goes into `ZOOM_MCP_ACCESS_TOKEN` and also into `ZOOM_WHITEBOARD_MCP_ACCESS_TOKEN`. The variable `ZOOM_DOCS_MCP_ACCESS_TOKEN` differs, since it takes a Zoom Docs MCP access token.